A platform lead has drafted a short list of harmless commands that he wants approved once for the whole agency, with everything else prompting. Claude for Government does not support that in Chat or Cowork in Claude Desktop. Administrators can turn the built-in **Web search**, **Web fetch**, and **Shell commands** tools on or off, or require approval for them, but they cannot allowlist individual commands within those tools.

For Code sessions, the **Claude Code** section of the Config page has no list of allowed commands either. One narrower route exists. Permission rules in a Claude Code managed-settings file on the device can allow individual commands, but they apply in Code sessions only where the organization's Claude Code settings don't reach those sessions. For Chat and Cowork, his nearest option is **Require approval for each command** on the **Shell commands** card.